Seismologists using an earthquake-catalog explorer ask many follow-up questions, and the developer has Claude dump its Python variables to disk after each answer so the next one can reload them. Claude's code execution tool can keep those variables alive instead. Reusing a container, by sending its ID in the `container` request parameter, preserves files. The Python interpreter state persists too under two conditions: the tool version is `code_execution_20260120` or later, and the request uses programmatic tool calling, which that version adds from within the sandbox.

```json
{
  "type": "code_execution_20260120",
  "name": "code_execution"
}
```

With `code_execution_20250825`, reuse keeps only the files. Claude Haiku 4.5 is an exception: it accepts the newer tool types, but programmatic tool calling and REPL state persistence aren't available on it, so they behave like `code_execution_20250825` there.